A backend developer wrote an MCP server with a tool that returns her company's database schema to Claude Code. The schema is long, the result gets truncated, and she has resorted to splitting it across several tools, one per group of tables.

Claude Code 2.1.91, released April 2, 2026, added a better route: an override for MCP tool result persistence. She applies it through this annotation:

```
_meta["anthropic/maxResultSizeChars"]
```

The annotation allows larger results to pass through without truncation, and database schemas were the example named for it. It has a ceiling of 500K. If her full schema fits under that limit, she can merge the split tools back into one; the override does not go beyond 500K.